**Our tooling expects session IDs shaped like the hosted service's. Any way to make self-hosted Claude Managed Agents emit that shape?**

Yes, through `server.id_marker`, which decides what comes right after the prefix in every ID that the self-hosted server creates. Its default, `local`, produces IDs such as `sesn_local_01…`. Switching it to `none` drops the marker and yields `sesn_01…`, the form that the hosted service uses.

```yaml
server:
  id_marker: none
```

The equivalent environment variable is `CMA_SERVER__ID_MARKER`. The setting covers each ID the server creates, and session IDs are just one example. After editing the settings file, restart your servers and check that they came up.